**Two organizations, one Claude Sonnet 5.5 transcript. We hand it over, the call succeeds, and the model seems to have forgotten its reasoning. Bug?**

That is expected behavior. Thinking blocks from Claude Sonnet 5.5 stay with the account that produced them, or an account linked to it. When any other account replays one, the block is dropped before the model sees it, and the request succeeds anyway.

On the Claude API and Google Cloud Vertex AI, you can see the drop by sending the preserved-thinking beta header. Each removed block is then reported like this:

```
{"type": "thinking_dropped", "reason": "organization_binding_mismatch", "path": ...}
```

Without the header, the drop is silent. Blocks produced by models earlier than Claude Sonnet 5.5 are not affected.